Picture a Claude API request with a custom scheduling tool, an `mcp_toolset` entry and `computer_toolset_20260801`, where the developer wants tool names and inputs to match the definitions. Only the scheduling tool can opt in, and only if its `allowed_callers` has no code execution caller. The MCP entry and the computer use toolset don't support the option, and neither do `browser_toolset_20260801` and the wait tool. Every other tool does. The option is strict tool use, which the `strict` property on a tool definition controls.